Google never hands a service account's numeric unique ID to another account, whereas an email such as `inference-worker@my-project.iam.gserviceaccount.com` can come back if the account is deleted and a new one is made with that address. This difference shapes federation rules in Workload Identity Federation for the Claude API. The readable address is worth matching, and so is the ID, because the ID protects the rule against a recreated account. In Google's identity token the address travels in the `email` claim and the unique ID in the `sub` claim, and the rule should match on both.